**Thinking is on, but the reasoning text is blank**

*I assumed that enabling thinking in the Claude Messages API means the reasoning streams automatically. On Claude Opus 5.6 my thinking deltas are empty strings from start to finish. Did something break?*

Nothing broke. Many Claude models leave out the thinking summary unless you ask for it. The `display` setting in the `thinking` parameter controls what text the `thinking_delta` events carry, and its default is `"omitted"`, meaning no text, on Claude 4.7 and later models and on Claude Mythos Preview. Under `"omitted"`, a block that holds reasoning still streams at least one empty `thinking_delta` and then its signature. To get a summary on those models, request it explicitly, as in this Python SDK argument:

```python
thinking={"type": "adaptive", "display": "summarized"}
```